Most service providers have their own preferred route for receiving DMCA takedowns: GitHub has a DMCA repo, Twitter/X has a copyright report, and YouTube has Content ID and a Copyright webform. Submitting through such a route is left to the user, while Claude writes the notice text and points out which intake path applies to the provider in question. This division of work is set by the ip-legal takedown skill in Anthropic's claude-for-legal repository.